An architecture practice built several drawing-note summarizers over the years, each pinned to whichever Claude Opus release was current. A new engineer must report which of them could be handled ahead of ordinary traffic.

The feature in question is service tiers, a legacy Claude API mechanism whose Priority Tier places requests above all others. Through the Messages API on the Claude API, four Opus versions support it: Claude Opus 4.8 (`claude-opus-4-8`), Claude Opus 4.7 (`claude-opus-4-7`), Claude Opus 4.6 (`claude-opus-4-6`) and Claude Opus 4.5 (`claude-opus-4-5-20251101`). She can compare each summarizer's `model` value with those four IDs. A match shows support only. Actually being served at Priority Tier requires an existing commitment, which is tied to one specific model version, so her report should also note the version in the practice's contract. New commitments can no longer be bought.